**Q: We've relied on the tool runner's `compaction_control` argument for long agent loops. Why is it missing in v1 of the Anthropic Python SDK?**

Version 1 of the Anthropic Python SDK removed client-side compaction from `client.beta.messages.tool_runner()`. Both the `compaction_control=` argument and the `CompactionControl` dict are gone.

Compaction, meaning summarising the conversation so far, is still available, but it has moved to the server. Server-side compaction summarises the conversation inside the API, whereas the client-side version needed an extra client round-trip. To turn it on in the tool runner, pass `betas=["compact-2026-01-12"]` and a `context_management` argument whose `edits` list contains an edit of type `compact_20260112`. Its trigger threshold must be at least 50,000 tokens.